**Can Claude ask for two tools at once through the Claude API?**

*My code grabs the first tool request in the reply and runs it. I figured there's only ever one per response. Safe assumption?*

That assumption will drop requests. Claude can ask for several tools in a single response. The `message.content` field is a list of blocks, and it can hold a `TextBlock` (ordinary text) alongside several `ToolUseBlock` items, each one a separate request to run a tool. For example, one response might include text plus one tool request for "10 + 10" and another for "30 + 30". Your code has to process each tool use block on its own, run it, and return a separate tool result block for it. Two requests mean two results.